**`federation().issuers()` in the Anthropic Rust SDK**

`client.organization().federation().issuers()` manages federation issuers in the Anthropic Rust SDK. `create`, `retrieve`, `update` and `archive` each return a `FederationIssuer`, and `list` returns `Page<FederationIssuer>`. This accessor has `archive` but no `delete` method.

| Method | Endpoint |
| --- | --- |
| `create(IssuerCreateParams)` | `POST /v1/organizations/federation_issuers` |
| `retrieve(IssuerRetrieveParams)` | `GET /v1/organizations/federation_issuers/{federation_issuer_id}` |
| `update(IssuerUpdateParams)` | `POST /v1/organizations/federation_issuers/{federation_issuer_id}` |
| `list(IssuerListParams)` | `GET /v1/organizations/federation_issuers` |
| `archive(IssuerArchiveParams)` | `POST /v1/organizations/federation_issuers/{federation_issuer_id}/archive` |